**The filter on Claude for M365 Sentry reports**

The Sentry report filter in Claude for M365 runs on the add-in's error reports before they are sent, when the user has signed in with a Claude account. It removes the error text, a failed tool's input, and the names of files, skills, and connectors from the fields known to carry them. Matching is done on field names rather than on content. As a result, the same kind of text stays in the report if it sits in a field that the filter does not name.